# Editing versus redlining in the docx skill

The docx skill that Anthropic used as an example in "How to create Skills: Key steps, limitations, and examples" (November 19, 2025) has two workflows for a Word file that already exists. One is for general editing. The other, redlining, records the edits as tracked changes for document review.

| | Editing workflow | Redlining workflow |
|---|---|---|
| Number of steps | Four | Six |
| Opening step | Read `ooxml.md` in full | Get a markdown representation |
| Planning | No separate step | Identify and group changes |
| Preparation | Unpack the document | Read the documentation and unpack |
| Making changes | Create and run a Python script with the Document library | Implement changes in batches |
| Packing | Pack the final document | Pack the document |
| Closing check | No separate step | Final verification |

**What they share.** Both make a complete reading of `ooxml.md` mandatory. The file runs to about 600 lines, and the instruction to Claude is "NEVER set any range limits when reading this file." It documents the API of the Document library, a Python library for OOXML manipulation, along with XML patterns for directly editing document files.

**What redlining adds to the reading.** Claude is asked to pay special attention to two sections of `ooxml.md`, "Document Library" and "Tracked Change Patterns".

**What redlining adds to unpacking.** The unpack script, `unpack.py`, suggests an RSID, and Claude copies it for use in the tracked changes it creates. An RSID is an identifier of the kind that appears on a text run as `w:rsidR`, for instance `<w:r w:rsidR="00AB12CD">`. Unchanged text keeps its original RSID, because Claude extracts the `<w:r>` element from the original and reuses it.